# Change plan: running a Claude API batch worker in a second AKS namespace

**Situation.** A worker in the `inference` namespace on Azure Kubernetes Service (AKS) calls the Claude API through Workload Identity Federation (WIF) and Entra Workload Identity. A copy must run in namespace `reports`, as the same user-assigned managed identity, `claude-inference-identity`.

**Change 1: a new annotated service account.** The `azure-workload-identity` webhook gets the pod's `AZURE_CLIENT_ID` from this annotation:

```yaml
apiVersion: v1
kind: ServiceAccount
metadata:
  name: claude-reports
  namespace: reports
  annotations:
    azure.workload.identity/client-id: <IDENTITY_CLIENT_ID>
```

The new pod runs as `claude-reports` and carries the label `azure.workload.identity/use: "true"`.

**Change 2: a federated credential for that account.** A federated credential trusts the cluster's OIDC issuer for one specific service account, so the existing one for `inference:claude-inference` does not cover the new account. `AKS_OIDC_ISSUER` holds the cluster's issuer URL:

```bash
az identity federated-credential create \
  --resource-group <RESOURCE_GROUP> \
  --identity-name claude-inference-identity \
  --name claude-reports-aks \
  --issuer "$AKS_OIDC_ISSUER" \
  --subject system:serviceaccount:reports:claude-reports \
  --audience api://AzureADTokenExchange
```

Leave `--audience` as shown. It is Microsoft Entra's fixed audience for incoming Kubernetes service account tokens, and it is unrelated to the app registration that represents the Claude API audience.

**Check: the Anthropic federation rule.** Decode the Entra token that the new pod obtains from its `client_credentials` exchange. It has the same claim shape as a managed identity token. Expect `iss` of `https://login.microsoftonline.com/<TENANT_ID>/v2.0`, `ver` of `2.0` and the tenant ID in `tid`. Both `sub` and `oid` hold the managed identity's object ID, `azp` holds its client ID (equal to `AZURE_CLIENT_ID`), and `aud` holds the audience app registration's client ID. These values describe the identity, the tenant and the audience, so they should equal what a rule on `audience`, `oid` and `tid` already matches.